**Q: What can dreaming in Claude Managed Agents find that one agent wouldn't notice by itself?**

A: Anthropic says dreaming, the scheduled process that reviews agent sessions and memory stores, surfaces patterns that a single agent can't see on its own. It names three kinds: recurring mistakes, workflows that agents converge on, and preferences shared across a team. Beyond finding patterns, dreaming restructures memory so that it stays high-signal as it evolves. Anthropic describes this as especially useful for long-running work and for multiagent orchestration, the Managed Agents feature in which a lead agent delegates pieces of a job to specialist agents. Dreaming launched as a research preview on May 19, 2026.